**Onboarding memo: your first workspace limit change**

Welcome to the platform team. We manage workspace rate limits with the Claude Rate Limits API, which needs Admin API credentials; a key scoped to a single workspace won't work. One restriction comes first: Claude Platform on AWS does not offer the call that sets workspace limits.

**The address.** Every change is a `POST` to this path:

```
/v1/organizations/workspaces/{workspace_id}/rate_limits/{rate_limit_id}
```

The path names one workspace and one rate limit group, which is a set of models or a category such as batch that shares limits. Changing three groups takes three requests.

**Finding the group's ID.** You will meet the same identifier under two names. The organization rate limits endpoint calls it `id`, and the workspace list endpoint calls it `rate_limit_id`. Either goes into the path. Never carry an ID from one organization to another, because each has its own; look it up again in every organization you manage.

A plain listing of a workspace shows only groups that already have an override, so it can't help with a group nobody has touched. Add `include_inherited=true`, and the groups you can set limits for come back with their `rate_limit_id`.

**The body.** Send a `limits` array with at least one `{type, value}` entry, and don't repeat a limiter type:

```json
{ "limits": [{ "type": "requests_per_minute", "value": 2000 }] }
```

An integer of zero or more stores an override for that type. A `null` removes the override. Types you leave unnamed aren't affected, so this body changes requests per minute and nothing else on the group.